**`access: "read_only"` on a memory store in a self-hosted sandbox**

In Claude Managed Agents (beta), a memory store attached with `access: "read_only"` to a session on a self-hosted environment gets two protections. First, the agent's `write` and `edit` tools refuse to change any file inside that store's directory. Second, the worker, which is the process you run to download stores into the sandbox and sync changes back, never uploads anything from that directory. The store's directory is its mount path under `/mnt/memory/`, such as `/mnt/memory/user-preferences/`.